The Riverside connector gives Claude a set of audio and media tools for videos and podcasts created on Riverside, an end-to-end platform for that kind of content. In the Claude marketplace listing, these tools include:

```
editing_apply_smart_mutes
editing_insert_audio
editing_insert_media_as_scene
editing_get_stock_media
editing_get_stock_music
editing_insert_stock_media
```

Cleaning up the audio is one of the tasks the listing says Claude can perform once connected.